Version `anthropic==0.116.0` is what the "Ship Your First Managed Agent" workshop was tested with, and a newer SDK may disagree with the call shapes in its stub comments. In that case Claude Code is told to report the mismatch rather than guess. Other practical details in the workshop's CLAUDE.md include the log's location in the container, `/mnt/session/uploads/app.log`, and the way to launch the dashboard whose chat panel displays the active parts: `streamlit run app.py`.